A research lab's knowledge base links to Claude sessions that ran in the cloud. Some links now lead nowhere because the scientists who ran those sessions cleaned them up, and the developer had assumed a fixed multi-year window.

Remote session transcripts (sessions in the cloud) other than Claude Tag have no default retention period. Users control them by default. For sessions that Claude starts from a chat, the organization's retention policy also applies. After content is deleted, the Compliance API cannot return it.

An integration that must keep chat content or remote session transcripts past deletion has to copy them early. Export chat, file, artifact and remote session content to your own archive as you ingest it. For the lab, the knowledge base should link to archived copies written at ingestion time. The Compliance API content endpoints involved serve Claude Enterprise data only.